**`register` and helpers that receive `$`**

`register` determines where a Claude Code mod's helper functions may be declared: validation refuses `$`, the mods API object, being passed to a function declared inside `register`. A helper that takes `$`, such as a `submitPrompt($, text)` retry wrapper, therefore goes above `register` along with its `pendingText` variable, while the `turn.complete` hook that calls it goes inside. This JavaScript outline shows the placement:

```javascript
// Above register
let pendingText = null
async function submitPrompt($, text) {
  // calls $.prompt.submit({ text }); saves refused or dropped text in pendingText
}

// Inside register
on('turn.complete', async ($, e, next) => {
  if (pendingText !== null) {
    const text = pendingText
    pendingText = null
    submitPrompt($, text)
  }
  return next(e)
})
```